Adaptive thinking runs on every request to Claude Fable 5.2 and Claude Mythos 5.2, because on these two models it is always on. What a developer adjusts is thinking depth, and the effort parameter is the control for that. For token counting, both models rely on the tokenizer that was introduced with Claude Opus 4.7, so they share one tokenizer as well as one thinking mode on the Claude API.